`data/tls.ext` holds the extensions for the server certificate of a manually provisioned MCP tunnel (Claude Platform research preview). It is passed with `-extfile` when the CA signs the CSR, which keeps the procedure working on OpenSSL 1.1.x, whereas `-copy_extensions` exists only in OpenSSL 3.0+. `TUNNEL_DOMAIN` is the tunnel's domain, and `data/ca.crt` and `data/ca.key` are the operator's CA.

```bash
cat > data/tls.ext <<EOF
subjectAltName = DNS:${TUNNEL_DOMAIN},DNS:*.${TUNNEL_DOMAIN}
authorityKeyIdentifier = keyid,issuer
extendedKeyUsage = serverAuth
EOF

openssl req -newkey rsa:2048 -nodes \
  -keyout data/tls.key -out /tmp/server.csr \
  -subj "/CN=${TUNNEL_DOMAIN}"
openssl x509 -req -in /tmp/server.csr \
  -CA data/ca.crt -CAkey data/ca.key -CAcreateserial \
  -out data/tls.crt -days 90 \
  -extfile data/tls.ext
```